A head of people at a software company is planning team changes and wants to know who actually works closely with whom, beyond what the reporting lines show. She also needs some overall numbers about the workforce.

The Windmill HR connector for Claude has a workforce insights feature for these questions. Its marketplace listing says it can query aggregated stats and surface each person's top collaborators through organizational network analysis. The connector's tool list includes one whose name carries the initials of that method:

```
ona_collaborators_top_query
```

She can ask Claude in plain language for a given employee's top collaborators in Windmill, or for aggregated figures across the organization.